The author of a small audit plugin worries that merely watching permission decisions will make every check run twice. Under Claude Code's sec-default mod, a plugin that only listens, or only tightens, adds no run of its own. The mod's `tool.check` hook first runs the chain as it is, and the answer passes if no link that may hold a person's plugin rewrote the verdict handed up to it. A rewrite means a more permissive decision, or the same decision under another reason, rule or hook; a tightening is no rewrite.

The mod reads this off `next.trace`, whose tiers the engine pins. A link that never called `next` is measured against a deny. A `prepend` entry beneath sec-default counts as well as a `user` one, because the engine lists neighbouring plugins that share a worker as one batch under the first member's tier.